A business reporter is preparing a story about a dispute over a product name, and her notebook holds a mix of narrow and broad questions. Some concern one company and one application. Others concern filing activity in general.

With the GleanMark plugin, which gives Claude live access to the U.S. trademark record, she can put both kinds to Claude. GleanMark's listing gives six examples of what a user can ask:

- whether a name is already taken in a category
- who owns a mark
- how often an owner opposes other applications
- why an application was refused
- how many applications were filed in a year
- who the top filers are in a class

She starts with ownership of the disputed mark, then asks how often that owner opposes other applications. For background, she asks for a yearly filing count and the top filers in the relevant class.